**Q: What does the canva-creator skill do if it can't tell which HubSpot plan I'm on?**

In Anthropic's small-business plugin, the canva-creator skill's HubSpot staging reference has Claude run a tier check whenever it is unsure whether you have Marketing Hub Professional, the plan that social post staging needs. Claude makes this call and looks at the account's `subscriptionType`:

```
GET /crm/v3/objects/companies?limit=1
```

If the HubSpot API returns a 403 on social endpoints, Claude is instructed to say: "HubSpot campaign staging requires Marketing Hub Professional. Your current plan doesn't include it. I can export a scheduling CSV instead — would that work?"